A firm quote needs a drawing, and once a drawing exists it returns to `rfq-to-quote` step 7 as path C2. Claude is instructed to give that answer in one line when someone asks to make a drawing-less price firm. A release, an override or a yes at Gate 3 cannot change the status; the estimator can only release the line at Gate 4 as a budgetary estimate. This rule governs path A lines in quote-build, a skill of the Claude for Manufacturing plugin.